When an agent's last context size equals its largest and no clearing or compaction event ever appears in the log, nothing was removed from the window during the run. Every turn added to the pile, ending at 335,279 tokens with "0 context event(s)" printed. This was the outcome of running with no context management, which the Claude Cookbook's context engineering notebook, published March 20, 2026, labels its baseline session.